**Briefing: wrong periods and unsupported figures in report-only systems**

Anthropic's Claude for Financial Advisors plugin includes rules for report-only portfolio systems, which look up households, accounts and current values and run reports but return no structured holdings. Two parts of those rules concern the period of a report and the origin of portfolio figures.

**The period**

According to the rules, a report's parameters can arrive with a date range already filled in, and that default is not the period on which Claude is working. The error it causes is silent. A report run with the default covers some other window, yet the call succeeds, so nothing signals that the period is wrong.

The rules answer this with three instructions. Claude is to set the start and end to the period that the work covers before running the report. It is never to pass a pre-filled range through. It is also to state the covered period wherever the report appears, "so a wrong range is visible rather than silent."

**The figures**

A current value can be looked up in these systems, but the rules are explicit about what it does not represent. It is not holdings, performance, allocation, drift, gains, fees or flows. Claude is never to infer any of those from the current value, and the same ban covers inferring them from a report.

Since the system has no holdings to supply, the advisor provides them. The rules name three routes, which are an upload, an export or a paste, and the holdings come with their quantity, market value and cost basis.